An IT hobbyist likes to know what he is installing and which outside addresses it talks to. His daughter has asked him to add a tool to Claude that puts their real neighborhood into Minecraft, so he checks its parts first.

The marketplace listing for Real City Map Design for Minecraft, made by Pagespool, shows two items under "What's included". The first is Pagespool for Arnis, which connects to api.pagespool.com. The second shares its name with the plugin, written as real-city-map-design-for-minecraft, and is described as being for use when someone wants a real town, city, neighborhood, street or landmark in Minecraft.

That gives him both answers: there are two components, and the outside address named in the listing is api.pagespool.com, reached through Pagespool for Arnis.